**`400` errors on project tag reports: access and unknown keys**

A `400` error from the Usage and Cost Analytics API on a project tag report (beta) has several possible causes, and two concern the organization's setup. One is that the organization doesn't have access to project tags; the support article "Track spend by cost code with project tags" says who has access. The other is that the request groups by a tag key that the organization hasn't created. To fix that one, compare the key with the tag's name on the tags page in claude.ai, at https://claude.ai/admin-settings/tags.